Before closing his ticket, a developer at a language school wants proof that the form went through. The school's lesson planners use a vendor's Claude-based drafting tool, and he applied to Anthropic from the vendor's link.

The proof is on the application's page in the Verification Portal, Anthropic's site for applying to programs. After an application for Enterprise Frontier Safeguards (in beta) is submitted from a vendor's link, that page shows **In review**. Anthropic reviews each application, which can take several weeks. If the page instead displays a message that the organization isn't eligible yet, the portal didn't send the application. No decision follows in that case, so waiting for one achieves nothing. He attaches the **In review** status to the ticket as evidence of submission, and keeps the ticket open if the eligibility message appeared in its place.